**Browser tab shows an error. What do I try first?**

*I just want to see my Claude Managed Agents session, and `ant beta:sessions connect --web` isn't cooperating.*

Work through these in order, on the machine that runs the `ant` CLI (1.32.0 or later):

1. Paste the printed URL into a browser's address bar within 2 minutes of it appearing.
2. If that fails or the time has passed, press Ctrl+C, rerun with `--no-browser`, and paste the new URL.
3. If the new URL also fails, press Ctrl+C and rerun without `--web` to use the terminal view.

A machine with no browser goes directly to step 3, since the local server accepts no connections from other machines.

```bash
ant beta:sessions connect sesn_011CZkZAtmR3yMPDzynEDxu7 --web --no-browser
```